**Estimating usage from displayed status text gives the wrong number**

Counting the words in the status lines that Claude Opus 5.6 emits between tool calls will not reproduce the Claude API's usage figures. Each line is a summary, typically one or two sentences with no fixed size, of a fuller note. That fuller note is what `usage.output_tokens` includes, `thinking_tokens` leaves it out, and Claude gets all of it again if the block is returned in the next request. The `thinking` blocks that work this way are progress updates, in beta.